**Q: Our overall conversion went up, but it dropped in every single segment. How can both be true?**

This pattern is Simpson's Paradox, in which a trend in aggregated data reverses once the data is segmented. The statistical-analysis skill in Anthropic's Data Analyst plugin uses this same case as its example: overall conversion goes up while conversion goes down in every segment, because the mix shifted toward a higher-converting segment. That segment now makes up more of the total, which lifts the overall figure even though each segment declined. The skill tells Claude to always check whether a conclusion holds across key segments.